**Waving some routines through and blocking another**

Rosa leads a mobile team. In Claude Code she is happy for Claude to run the commit and pull-request review routines without asking her, but the deployment routine should be off limits to it.

All three routines are skills, and permission rules can name skills individually. `Skill(name)` is an exact match, and `Skill(name *)` is a prefix match that accepts any arguments.

```text
# Allow rules: skip the prompt
Skill(commit)
Skill(review-pr *)

# Deny specific skills
Skill(deploy *)
```

An allow rule only skips the prompt. It doesn't act as an allowlist: after Rosa adds the two allow rules, Claude isn't limited to `commit` and `review-pr`. That is why `deploy` needs a deny rule of its own.